After running his test questions through the Claude API, a recipe-app developer named Luc has a spreadsheet full of replies and no idea what to do with them. Skimming leaves him with impressions like "mostly okay," which he cannot compare from one day to the next.

The fourth step of a prompt evaluation workflow fits here: feeding the results through a grader. A grader evaluates the quality of each of Claude's responses, and it does so by examining two things together, the original question and Claude's answer. Luc should therefore pass it pairs, not replies alone. For example, the question "How do I make oatmeal?" goes in alongside the cooking instructions Claude returned. The grader's output is an objective score for that pair, typically from 1 to 10.